Two analysts on the same deal team get different earnings and cash figures for one company and suspect they defined the terms differently. The comps-analysis skill in the market-researcher plugin of Anthropic's financial-services GitHub repository has Claude write key definitions into the notes of a comparable company analysis, so the method is on the sheet.

The notes state the calculation method for EBITDA (earnings before interest, tax, depreciation and amortization), for which the skill lists "Gross Profit + D&A, or Operating Income + D&A", with D&A meaning depreciation and amortization. They give the Free Cash Flow formula, Operating CF - CapEx, meaning operating cash flow minus capital expenditure. Special metrics are explained too, such as Rule of 40 (Growth % + Margin %, used for SaaS) and FCF Conversion. Time periods are defined as well, including LTM (last twelve months) and the periods over which CAGR, compound annual growth rate, is calculated.